**`attached` versus `unattached` external key configs**

`attached` and `unattached` are the two values of `attachment.type` on an external key config (`BetaExternalKey`) in the beta Claude API. The encryption path uses a config only when it is `attached`, meaning a live or archived workspace encrypts its data under it. An `unattached` config is inert, and it can be deleted.